**Day-to-day data work with the Softr connector**

The Softr connector is not limited to building apps in Softr, an AI app builder. For day-to-day use, it also lets Claude work directly with the user's data. Claude can search records, filter them and aggregate them, and it can create or update records in bulk.